Async tools in the Claude API change what goes into the reply when Claude has requested several tools in one response and one of them is slow. All of the tool results are still sent back in a single `user` message. In that message, however, the slow call's result is a running result. The call's outcome is not part of that message and follows in a later one.